**"Add group" in Claude Enterprise**

The "Add group" button in Organization settings > Groups creates a group on a Claude Enterprise plan. After clicking it, the admin enters a Group name. Three items are optional: a Display name, custom roles to assign, and Visibility settings. The admin then searches for and adds members, or clicks "Add all members" to include everyone in the organization, and finishes by clicking "Add group." A Display name replaces the group name on in-product surfaces like the project sharing picker. When that field is blank, the group name is used.